**Does the Anthropic SDK for Rust project say anything about who is welcome to take part? I'm new to open source and a bit nervous.**

It does. The anthropics/anthropic-sdk-rust GitHub repository, home of the Anthropic SDK for Rust, has a Code of Conduct in the file CODE_OF_CONDUCT.md, and it opens with a commitment to "a welcoming and respectful environment for everyone who participates in this project." Level of experience is named outright as something that commitment holds regardless of. The full list is age, body size, disability, ethnicity, gender identity and expression, level of experience, nationality, personal appearance, race, religion, and sexual identity and orientation.